**Where is the event name in a Claude API webhook payload? The `type` just says "event".**

*I'm handling webhooks from the Claude API (beta) and planned to switch on the top-level `type`. It comes through as `"event"` every time. Is something broken?*

Nothing is broken. Each webhook payload is a `BetaWebhookEvent` object, and its top-level `type` is the object type, which is always `"event"`. The envelope has three other fields: `id`, `created_at` and `data`. The `data` field is a `BetaWebhookEventData` object, and its own `type` holds the specific event name, such as `session.created` or `agent.updated`. Route on `data.type`. In Python, with the payload parsed into a dict:

```python
def handle(payload):
    event_name = payload["data"]["type"]
    if event_name == "session.created":
        print("new session", payload["data"]["session_id"])
    elif event_name == "agent.updated":
        print("agent changed", payload["data"]["agent_id"])
```